Suppose several eligible end customers share one AWS account that has zero data retention (ZDR) on Amazon Bedrock. As you shift their Claude traffic into that account, after the Anthropic account team has confirmed ZDR, each request must be tied to the customer it serves. A request for customer A carries A's identifier and a request for customer B carries B's. That identifier is the user profile ID, and on Amazon Bedrock its place is the body of the request.